An architect at a firmware-analysis company is filling in a table of which Claude models can return a declined request on each API. She ticks every box in the Claude Mythos 5.2 row and is about to repeat that for Mythos 5.1 and Mythos 5.

Half of those ticks should come off. The declines in question are classifier refusals, where a safety check ends a response with no answer or only part of one. On the Claude API, all three Mythos models are listed for classifier refusals in the Messages API, where the status is Available. None of the three is listed under Managed Agents, where the status is Beta.

Her Mythos rows should be ticked in the Messages API column only. For those calls, the code looks for `stop_reason` set to `refusal` and reads `stop_details` for the explanation.